For an elegant presentation that calls for dusty, muted tones and a soft, sophisticated look, the theme-factory skill in Anthropic's anthropics/skills repository on GitHub offers a matching theme. Its name is Desert Rose, and its definition sits at the path `skills/theme-factory/themes/desert-rose.md`. That file is where the theme's character and its suitability for elegant presentations are stated.